`BetaMcp::tools($tools, $mcp)`, `BetaMcp::message($message)`, `BetaMcp::resourceToContent($resource)` and `BetaMcp::resourceToFile($resource)` make up the client-side MCP helpers in Anthropic's PHP SDK. In order, they convert Model Context Protocol (MCP) tools for `$client->beta->messages->toolRunner()`, a prompt message to Claude API message format, a resource to a content block, and a resource to a file object for upload. They rely on the official MCP PHP SDK, `mcp/sdk`, which this command installs along with the Anthropic SDK and Guzzle:

```bash
composer require "anthropic-ai/sdk" "guzzlehttp/guzzle:^7" "mcp/sdk"
```